Private and public universities that use Claude in a vendor's product fill in Anthropic's vendor-link application differently from companies. Both types give an accreditation ID and may omit the registration number. A public university adds a government web page that names it, and it may also leave out the finance figure and the majority owner. An exception holds for a separate legal entity and for a government-owned or controlled lab, enterprise or fund, each of which still provides its registration details.